Windows/IIS-style servers strip ":" together with the rest of an NTFS alternate data stream suffix, and that rewrite can turn a path back into a traversal sequence. The Claude Tag Custom Gateway sample therefore rejects ":" in proxied paths, along with every other character some class of upstream server is known to rewrite this way. This deliberately conservative rule is part of how the gateway treats proxied path segments: each is decoded, checked for traversal including multiply encoded forms, and re-encoded to a single unambiguous encoding ahead of building the upstream URL.